**Q: I have no accounting tool hooked up, only CSV exports. I've heard report-builder is fine with that and won't quiz me again on each run. True?**

Both points are true. The "what not to do" list in the report-builder skill, part of Anthropic's Small Business plugin, tells Claude not to treat "no connectors" as a blocker, because the CSV path is a first-class mode. It also tells Claude not to interview the owner about a report they already defined, and to check `saved_reports.md`, the file of stored report definitions, first every time.

A third item on that list removes another interruption: Claude should not ask permission to pull data. The skill's wording is "The skill was invoked. Run it."